**Q: I've integrated plenty of APIs and don't need lessons. What I want is working examples for Claude that I can reproduce myself. Which Anthropic resource has those?**

Open the Claude Cookbook at https://platform.claude.com/cookbook. It provides replicable code samples and implementations, meaning code you can reproduce in your own work with Claude. Since you are skipping lessons, you can pass over the courses at https://academy.claude.com/courses, which teach building with Claude step by step. Should you later want a deployable application built with the Claude API, that is a separate resource: Claude Quickstarts, on GitHub at https://github.com/anthropics/claude-quickstarts.